Research and development spending is laid out starting from staff: a row for headcount, a row for compensation per head, and a row for personnel costs. Other R&D costs come next, followed by total R&D and a final row giving that total as a percentage of revenue. These six rows make up the R&D Expenses template that Claude uses in Task 2, Financial Modeling, of Anthropic's initiating-coverage skill, in the equity-research plugin of the `anthropics/financial-services` GitHub repository.